A conference information kiosk gets crowds between sessions and near silence during talks. It already caches its Claude API prompt, and the developer is debating whether a longer-lived cache entry would be worth adopting.

The kiosk's request timestamps can size that decision. A TTL-walk simulation sorts the timestamps and counts a cache hit whenever the gap to the previous request is no longer than the TTL (the cache entry's lifetime), since each read refreshes the entry. The developer runs it once for every cache TTL the platform offers, on the same traffic.

Suppose the shorter duration simulates at a 70% hit rate and the longer one at 88%. The 18-point difference is the ceiling of the longer-TTL lever on this kiosk's real traffic: the most the change could gain. If both durations gave nearly equal rates, the lever would have little to offer here.